A solo developer starting a trip-itinerary app writes her agent files and her GitHub Actions workflow on the same afternoon, planning to let automation handle the very first sync to the Claude API.

The first run belongs on her own machine. `ant apply`, the `ant` CLI command (version 1.30.0 or later) that creates resources from files, writes the lockfile `claude-lock.json` on its first run. Her workflow's last step saves changes like this:

```bash
git diff --quiet claude-lock.json && exit 0
git commit -am "Update claude-lock.json [skip ci]"
```

That step commits changes only to a lockfile Git already tracks, so a brand-new one would go uncommitted. She should run `ant apply` locally from the repository root, naming her files, approve the plan, and commit `claude-lock.json`. Only after that should she turn the workflow on.